**I'm writing the code that parses Zoom's Server-to-Server OAuth token reply. What does it look like, and is `scope` an array?**

In the example given by the `build-zoom-rest-api-app` skill of the Zoom plugin (Anthropic's knowledge-work-plugins repository), `scope` is not an array but a single string with the scopes separated by spaces. That sample response is JSON with four fields: `access_token`, `token_type` with the value `bearer`, `expires_in` with the value 3600, and `scope`.

```json
{
  "access_token": "eyJhbGciOiJIUzI1NiJ9...",
  "token_type": "bearer",
  "expires_in": 3600,
  "scope": "meeting:read meeting:write user:read"
}
```